**Same topic, different tool decisions**

Two similar questions can lead to opposite choices about tools. "Who won the superbowl in 2022?" got a direct text answer from `claude-haiku-5-5`, with no tool involved. "Who won the most recent Super Bowl?" made the same model ask for a `web_search` call. Both requests carried a detailed system prompt telling Claude to search only for queries it could not confidently answer, and both let the model decide through the Claude API's `tool_choice` value `{"type": "auto"}`. These runs are recorded in "Tool choice", a Claude Cookbook notebook published May 15, 2024.